**Q: Got `storage_capacity_reached` from the Claude API's External Storage beta. Does the error tell me which part of my request caused it?**

It does. The details object for this error is `BetaStorageCapacityReachedErrorDetails`, and it carries two fields:

- `error_code: "storage_capacity_reached"` identifies the error.
- `field: string` names the request field at fault.

Read `field` to see which part of your request the error refers to. Not every External Storage error details object includes this pointer. The similarly named `BetaStorageAttachLimitReachedErrorDetails`, for instance, lists only `error_code: "storage_attach_limit_reached"`, so check the code before your handler looks for `field`.